# Reading the update call: a Python snippet explained argument by argument

The following Python SDK call points a Claude Managed Agents (beta) agent at Claude Opus 5.6. In it, `client` is the SDK client and `agent` is the agent that you retrieved beforehand.

```python
updated_agent = client.beta.agents.update(
    agent.id,
    version=agent.version,
    model={
        "id": "claude-opus-5-6",
        "effort": "medium",
        "inference_geo": "us",
    },
)

print(updated_agent.model)
```

**`agent.id` and `version=agent.version`** both come from the retrieved agent.

**`"id"`** names the new model.

**`"effort"` and `"inference_geo"`** set the effort level and pin where inference runs. The values `"medium"` and `"us"` are examples; change or remove them to fit your own choices.

**What is absent** also counts. No `speed` key appears, so the updated agent runs at `"standard"` speed. To stay in fast mode on a model that supports it, the object needs `speed` set to `"fast"`.

## What the call leaves untouched

The update produces a new agent version, and three kinds of dependents stay on the old one: version pins, scheduled deployments, and other agents that list this agent. You move each of them yourself. Updating a listing agent gives that agent a new version too, so its own pins, deployments and listing agents need the same treatment.

## When not to run it

If the Terraform provider manages the agent, a direct call like this one doesn't last, because the next `terraform apply` restores the previous model. Put the `model` object in the agent's Terraform resource instead. On Amazon Bedrock, some migration steps differ from those shown here.